A university library gives Claude access to its lending system from three servers running Docker Compose. The install was accidentally tied to another department's identifier, and when the administrator looks for the install's token on the intended page in claude.ai, it isn't listed.

In Claude Enterprise, correcting an MCP tunnel ID includes checking whether the install's connect token is on the correct tunnel's page. Where it is, there is nothing to store. Where it is missing, as here, the developer asks an Owner for a connect token from the correct tunnel.

Timing differs by host. The first host gets its token in `data/connect-token` during the credentials stage. Added hosts, the library's second and third servers, wait until a later step calls for it. For an install with its own server certificate, that step comes during deployment, when a wrong `.env` on each added host is corrected.